**A developer asks:** How does an Anthropic federation rule know which of my SPIFFE workloads is calling? I'm not sure what I'm supposed to match on.

**Answer:** Match on the workload's SPIFFE ID. SPIFFE gives every workload a stable identity URI in the form `spiffe://<trust-domain>/<path>`. A JWT-SVID, the signed JSON Web Token that proves this identity, carries the URI in its `sub` claim, as the JWT-SVID spec defines. That makes `sub` mean the same thing in SPIRE and in other SPIFFE implementations. When you set up Workload Identity Federation for the Claude API, write the federation rule against that ID. For a trust domain of `prod.example.com`, the value begins with `spiffe://prod.example.com`, followed by the workload's path.